**What do the tool names in the Infor plugin for Claude look like? Is there a common pattern I'd recognize?**

Every tool shown on the Infor plugin's Claude marketplace listing has a name that begins with the prefix `M3_`. The plugin connects Claude to Infor CloudSuites starting with Infor M3. These are six of the listed names:

```
M3_APS370MI_LstRecByPO
M3_APS450MI_CheckLineTol
M3_ARS200MI_SearchInvoices
M3_CMS055MI_LstByCustomer
M3_CMS975MI_Search
M3_CPS100MI_SelTotalLoad
```

In each of these, `M3_` is followed by a segment ending in `MI`, such as `APS370MI` or `CMS975MI`, and then by a final part such as `SearchInvoices` or `LstByCustomer`. Some middle segments appear in several tools: the listing has both `M3_APS370MI_LstRecByPO` and `M3_APS370MI_Search`.